**Sorting an agent's features by async compatibility**

Picture an agent that uses an MCP server through the connector, a server tool, tool calls made from Claude's code, and one slow custom tool that Claude calls directly. Only the last can be answered with `status: "running"` and finished later. The other three remain usable in the request, just never deferred. Earlier responses that contain thinking blocks are supported, although changing the wait tool entry or earlier calls and results needs care, and `thread` works within limits. This is the compatibility picture for async tools on the Claude Messages API.